Signing in to Claude worked a minute ago in Dmitri's Linux terminal on his Windows PC, yet his board-game rules explainer, launched from an ordinary Windows prompt, acts as if he never signed in.

The two steps happened in different environments. On Windows, the `ant` CLI for the Claude API can be installed inside Windows Subsystem for Linux (WSL) with the curl command:

```bash
curl -fsSL https://platform.claude.com/install/ant.sh | sh
```

Dmitri did that and then ran `ant auth login` inside WSL, which stored an access token for his workspace. When you sign in with the CLI inside WSL, your code must also run inside WSL so that it finds the sign-in. He starts the rules explainer from his WSL terminal instead, where a Claude SDK client created with no arguments picks up the token.